# Troubleshooting Claude connectors

Connectors link Claude to outside services and give it tools, the actions it can take in each service. The entries below start from your connectors list at claude.ai/customize/connectors/yours.

**The connector's row shows Reconnect.**
Claude has lost access to the service. Select **Reconnect** and sign in again.

**The connector's page shows Connect, though you used it before.**
This is what the page displays after **Disconnect** has been selected, either on the page or in its three-dot menu. Disconnecting signs Claude out of the service. Select **Connect** to sign back in.

**You want Claude to ask before using a tool, including in Auto mode.**
Open the connector's page and go to **Tool permissions**. Set the tool, or its group, to **Always ask**, which has Claude ask even in **Auto** mode. If **Always ask** isn't listed, that can be expected, since not every account has it.

**A tool's permission isn't what you intended.**
The same **Tool permissions** area handles this. Besides **Always ask**, the choices are **Always allow**, **Needs approval**, and **Blocked**, and you can apply one to a single tool or to a group of tools.

**A connector added in claude.ai is missing from Claude Code.**
Check how you signed in. Claude Code gets your claude.ai connectors when you sign in with your Claude account. That holds for Claude Code in the terminal and in cloud sessions.